**Q: Why is `sources.instructions` an array of objects on my Claude Tag channel? I expected the instruction text again.**

The text lives in `settings`. In the Claude Tag API (beta, Claude Enterprise only), `sources` names the level that each stored value comes from. For instructions stored on the channel itself, you get this:

```json
"instructions": [
  {
    "type": "slack_channel",
    "slack_channel_id": "slch_011CZkZmRt4vNq8sHbYw2KdX"
  }
]
```

A workspace object that stores instructions has the matching entry for its own level:

```json
{
  "type": "slack_workspace",
  "slack_workspace_id": "slws_011CZkZnWa7xPc3uJfZe5LgT"
}
```

Read `type` to learn the level. The ID beside it is the API's own ID for that channel or workspace, not Slack's.